**New admin here. People mention Claude Tag "scopes". What are they, and how many are there?**

A Claude Tag scope is a level at which settings can exist for Claude in Slack. There are three, listed from nearest to broadest:

1. The channel
2. The channel's workspace
3. Your organization's Slack defaults

These levels determine which value applies for the settings of the Claude Tag API, which is in beta and available to Claude Enterprise organizations only. Three is the normal count, but two kinds of channel can have one more level: a code channel (one started from another channel) and a channel shared across a Slack Enterprise Grid.